# How to list a Claude Tag Bundle's GitHub repositories with curl

Get Bundle Repositories is a beta endpoint of the Claude API. It shows which GitHub repositories a Claude Tag Bundle lets Claude write to and which it lets Claude only read. These steps call it from a shell.

**1. Set the Bundle's identifier.** The endpoint has a single path parameter, the string `bundle_id`. Bundle identifiers begin with `capp_`.

```bash
BUNDLE_ID=capp_011CZkZjLP1cWxj5EtMmdgbq
```

**2. Choose the headers.** Two optional headers are accepted: `anthropic-version`, which is a string, and `anthropic-beta`, which is an array of AnthropicBeta values. The request below sends `2026-10-21` for the first and `experimental-claude-tag-2026-10-21` for the second. The API key travels as a bearer token in the `Authorization` header, read here from `ANTHROPIC_API_KEY`.

**3. Send the GET request.**

```bash
curl https://api.anthropic.com/v1/organizations/claude_tag/bundles/$BUNDLE_ID/repositories \
    -H 'anthropic-version: 2026-10-21' \
    -H 'anthropic-beta: experimental-claude-tag-2026-10-21' \
    -H "Authorization: Bearer $ANTHROPIC_API_KEY"
```

The last header is in double quotes so that the shell expands the variable. The two fixed headers can stay in single quotes.

**4. Read the result.** A 200 response looks like this:

```json
{
  "bundle_id": "capp_011CZkZjLP1cWxj5EtMmdgbq",
  "read_only_repositories": [
    "acme/docs"
  ],
  "repositories": [
    "acme/api",
    "acme-labs/*"
  ],
  "type": "bundle_repositories"
}
```

The `bundle_id` in the body matches the one placed in the path. In this response the Bundle gives Claude read-only access to `acme/docs`, and the two entries under `repositories` carry write access.